**The `"*"` key under `plugins`**

`"*"` assigns a level to every plugin that isn't listed by name in the `plugins` field of a `"by_plugin"` marketplace entry in Claude Desktop on 3P, version 20.3155.0 or later. The key can be omitted. In that case users can install the unnamed plugins themselves, unless `marketplace.json` on a trusted origin sets another level.

```json
"installationPreference": "by_plugin",
"plugins": { "deploy-guard": "required", "*": "available" }
```